**Q: Any model should work as the advisor for Claude Sonnet 5.5, shouldn't it? I was going to pick Claude Sonnet 5.**

That pairing returns a 400. The executor is the model running your request, and the advisor tool has its own `model` field naming the model it uses. The Claude API checks the combination. With Claude Sonnet 5.5 as executor, these advisor values are rejected:

- Claude Opus 4.8
- Claude Opus 4.7
- Claude Opus 4.6
- Claude Sonnet 5
- Sonnet 4.6

Choose an advisor `model` outside this list. A 400 isn't retryable, so the request keeps failing until you change that field.